**`settings` in Set Up Slack Channel for Claude Tag**

The Claude API's beta Organization endpoint below accepts an optional `settings`, which, when sent, is applied as an update applies it.

```
POST /v1/organizations/claude_tag/slack_channels
```

Setting the Slack channel up for Claude Tag and applying `settings` are two steps. When the second step is refused, the response is the refusal, yet the channel stays set up with every setting unset. The error's `details.slack_channel_id` holds the channel's identifier.